**Indentation check, please. In my copy of Field monitor I put `effort: low` at the top level of the frontmatter, lined up with `name`. Does that match the template?**

It doesn't. In the Field monitor quickstart for Claude Managed Agents, `model` is an object, and both the model ID and the effort level are nested inside it:

```yaml
name: Field monitor
description: Scans software blogs for a topic and writes a weekly what-changed brief.
model:
  id: claude-opus-5-6
  effort: low
```

Move your `effort` line under `model` and indent it to the same depth as `id`. The frontmatter is the YAML block between the `---` lines at the top of `agent.md`, and these two nested keys are how the template declares that it runs on `claude-opus-5-6` at low effort.